The owner of a family restaurant scrolls through her public listing and notices that older comments disappear behind "more" links. She wants all of them considered. The review-reputation skill in Anthropic's Small Business plugin prefers an export for public reviews, and it says that Google Business Profile and Yelp both let the owner download their reviews. An export carries the rating, the date, the reviewer's name and the full text, and it includes reviews that the public page paginates away. The skill tells Claude to ask for an export the first time it runs. According to the skill, this takes the owner two minutes and improves every run afterward. She downloads the files from both sites and hands them over at that first run.